**Are tool arguments already parsed for me?** *Hand-written loop, Anthropic Go SDK. I expected typed arguments on the block, and I'm unsure what ends the loop.*

You parse them yourself. Each item in `resp.Content` is a `ContentBlockUnion`; `block.AsAny().(type)` reveals its variant. For a `ToolUseBlock`, `variant.JSON.Input.Raw()` returns the input as a raw JSON string for `json.Unmarshal`. For termination, compare `resp.StopReason` with `anthropic.StopReasonToolUse`: run tools only when they match, because any other stop can cut a call off. Handle `anthropic.StopReasonPauseTurn` earlier by re-sending, and otherwise break.

```go
if resp.StopReason != anthropic.StopReasonToolUse {
    break
}
for _, block := range resp.Content {
    switch variant := block.AsAny().(type) {
    case anthropic.ToolUseBlock:
        var in struct {
            A int `json:"a"`
        }
        if err := json.Unmarshal([]byte(variant.JSON.Input.Raw()), &in); err != nil {
            log.Fatal(err)
        }
    }
}
```